A fresh workspace, with the **Enterprise Frontier Safeguards** card chosen as you create it, is the only way some organizations can start using EFS (beta) on Claude Platform on AWS. Their production traffic should remain on the current workspaces until the setup check is complete. This applies to organizations with a Legacy Zero Data Retention arrangement: the Claude Console won't let them select the card for a workspace that already exists on **Legacy ZDR**, and labels it **Ineligible** there.